OAuth is the recommended requirement for every Model Context Protocol (MCP) server reached through a Claude Enterprise MCP tunnel. Although a tunnel serves only the organization that created it, the tunnel performs no authentication of callers, so each server should require authentication itself. When the authorization server also sits on the private network, OAuth sign-in can be set up through the tunnel.